**Tried reusing my user-preferences deserializer on Compliance API group members and it broke. Aren't people shaped the same everywhere?**

The two shapes differ. A group member record is flat:

```json
{ "user_id": "user_01WxYzAbCdEfGhJkMnPqRsTu", "email": "priya@example.com" }
```

A record from the user preferences endpoint (beta, Claude Enterprise only) wraps the person in a `user` object and names the fields differently:

```json
{ "user": { "id": "user_01WxYzAbCdEfGhJkMnPqRsTu", "email_address": "priya@example.com" } }
```

Both snippets are trimmed to the identity fields. Map `user_id` to `user.id` and `email` to `user.email_address` when normalizing. If your model also has a name column, fill it from the organization users list: look up the member's `user_...` ID there and read `full_name`.